Anthropic's Python example of fallback credit recovery (beta, `fallback-credit-2026-07-01`) uses two models. The original request goes to `claude-opus-5-5`. If it is refused, every retry goes to `claude-opus-4-8`, whether or not it carries the refusal's credit token. The last line prints `response.model`, which shows the model that produced the final answer. Here `send` is a helper that calls `client.beta.messages.create`:

```python
response = send("claude-opus-5-5", messages)
# after a refusal, for each attempt:
response = send("claude-opus-4-8", retry_messages, retry_token)
print(response.model)
```